Devika runs a small bakery and drafts her menus with Claude Pro. A friend told her there is a switch deciding whether her chats feed into future models, but she has clicked around the app without knowing what it is called.

The control is labeled "Help Improve Claude". In a consumer Claude account, such as Free, Pro or Max, it sits under Settings > Privacy and determines whether the account's data is used for model training. It is a toggle, so clicking the button turns it off or on.

If Devika turns it off, Anthropic will not use her new chats or coding sessions for future model training and will stop using her stored ones in future runs. Training already started and models already trained still include her data, and conversations flagged by safety classifiers may still be used for trust and safety purposes.